The Claude for Government portal has three views, and a person's role decides which ones are reachable. The Tenant view is for tenant administrators, who manage the agency's overall deployment. The Organization admin view is open to organization owners and to tenant administrators. The Account view is available to everyone. A link in the page footer switches from one view to another.